**For roadmap planning: what's the earliest date Claude Opus 4.6 could stop being available?**

February 5, 2027. Anthropic's commitment is that Claude Opus 4.6 (`claude-opus-4-6`) will be retired no sooner than that date, which is one year after its release on February 5, 2026. Read the date as a lower bound and not as a scheduled shutdown: "not sooner than" rules out an earlier retirement, but it does not say that retirement happens on that exact day. The model's current status is Active (legacy), so it remains usable while Claude Opus 5.6 is the current Opus model. A cautious roadmap would have the migration to Claude Opus 5.6 finished before February 5, 2027. Anthropic's model deprecations page lists lifecycle status and retirement commitments for every Claude model.